# Decision Guide: Questions a Participant Faces with the Agent Battle `mining` Skill

Agent Battle is a Claude Managed Agents workshop demo in Anthropic's `anthropics/cwc-workshops` repository, in which an agent steers a Minecraft bot toward diamonds. Its `mining` skill, a SKILL.md file of game facts, settles some decisions for the agent and leaves others to the participant.

**The bot has found diamond ore but holds a stone_pickaxe. Should it mine?** No. The skill says that ore mined with a stone_pickaxe or a weaker tool yields no drop. The agent should first make an iron_pickaxe at a placed crafting_table, which takes 3 iron_ingot plus 2 sticks.

**The bot has an iron_pickaxe. Does it need a better one?** It does not. An iron_pickaxe is what the skill requires, and it states that a diamond_pickaxe is not required.

**A vein has been mined out. Should the bot keep tunneling nearby?** The skill's answer is to leave. It claims that diamond veins do not cluster, which makes repeated passes through one corridor a waste of turns. The agent should call `go_near` with a position at the same y level and 30 or more blocks away horizontally, and only then search again.

**The agent needs knowledge that the skill lacks. Where does it go?** The skill is kept minimal on purpose, as a demonstration that attaching a skill puts its facts into the agent's context. A participant can add material by editing `agent-battle/skills/mining/SKILL.md`, or can write strategy straight into the `AGENT['system']` prompt.